`srt-proxy`, the standalone HTTP proxy of Anthropic's Sandbox Runtime, limits buffering both overall and per connection. Across all connections, buffered request bodies and response queues may total 256 MiB together. A single connection may have 1 MiB queued for the client. Under Bun, a connection may also buffer 4 MiB of request body, while under Node the runtime's own backpressure is what bounds the request body.